**Delivery modes and the zero-token request**

A Claude API request can be sent as an ordinary call, as a streamed call (`stream: true`), or as an item inside a Message Batches request. Of these three, a prompt cache pre-warm accepts only the first.

A pre-warm is a request with `max_tokens: 0`. The API performs prefill, writes the cache at the `cache_control` breakpoint and returns immediately with `content: []`, `stop_reason: "max_tokens"` and a populated `usage` block. Its purpose is to remove cache-miss latency from the first real request.

| How the `max_tokens: 0` request is sent | Result |
|---|---|
| Ordinary non-streaming call | Accepted, provided no other rejected setting is present |
| With `stream: true` | `invalid_request_error` |
| Inside a Message Batches request | `invalid_request_error` |

The streaming rule matters most for chat applications that route every call through one helper function with streaming switched on. Such a helper needs a non-streaming path for the pre-warm, even though the real conversation continues to stream.

The batch rule affects teams that hope to bundle several warm-ups into a single batch submission. Each pre-warm has to be sent as its own direct request. Warming many distinct prefixes speculatively is also a poor trade, because each one is a cache write at about 1.25× and the cost can exceed the latency saved.

Before zero was used, developers warmed the cache with `max_tokens: 1`. The zero-token form supersedes that workaround. It leaves no stray token of reply to throw away, it bills zero output tokens, and a reader of the code cannot mistake it for a request that wants an answer. The usual cache-write charge remains.